The web and mobile versions of a birdwatching journal were written by different people. Both send sighting photos to the Claude API for a short description, yet the settings disagree, and the maintainer fears that users are getting two different models:

```text
web:    claude-haiku-4-5
mobile: claude-haiku-4-5-20251001
```

Both names lead to Claude Haiku 4.5. On the Claude API, `claude-haiku-4-5` is a convenience alias, a shorter name that stands in for a full ID. A request that uses it is resolved to the pinned snapshot `claude-haiku-4-5-20251001`, which is exactly what the mobile app names directly. The maintainer can standardize on one string for tidiness, and the dated one spells out the snapshot.

These two strings are the Claude API names. Other platforms list their own IDs, such as `anthropic.claude-haiku-4-5` on Amazon Bedrock.